**Windsor.ai for Finance is read-only, correct? Reports and nothing else?**

No, the Windsor.ai for Finance plugin for Claude can also make changes in two of the services it covers. In Stripe it can create customers and subscriptions. In QuickBooks it can create, import, update, recategorize, void and delete transactions. The plugin's listing names write actions for those two services, while its reporting spans Stripe, QuickBooks, PayPal, Xero, Chargebee and Braintree. One of its skills, finance-manage, is described as making confirmed changes in Stripe and QuickBooks Online through Windsor.ai.